**Briefing: reported results of Humach's Claude deployment**

**Company.** Humach ("humans + machines") is a customer experience (CX) solutions provider with more than 35 years in the business. Claude in Amazon Bedrock runs its AI-assisted agents and digital workers across multiple customer channels. The results below are those reported in the Claude customer case study on Humach, which does not name a Claude model version.

**Efficiency.** Operational efficiency rose by 15-20%. The case study credits optimized responses from Custom Language Models, which are the component that processes and indexes client-specific content into tailored knowledge bases.

**Automation.** About 20% of calls were automated as customers adopted AI-powered self-service options built on Claude. The case study's headline form of this result is a 20% increase in customer support call automation.

**Human agents.** In Humach's deployment, according to the case study, Claude summarizes relevant information and provides context-aware suggestions. Agents resolve customer issues faster and more accurately as a result, and they have fewer repetitive tasks.

**Humach's clients.** The businesses that Humach serves get self-service knowledge that lets users find answers without speaking to a live agent.

**Stated plans.** Humach said it plans to expand its use of Claude and other AI technologies in its mAI Pilot platform. At the time of the case study it was exploring three advanced features, which were under exploration rather than reported as delivered:

- AI-powered testing and evaluation of its own systems
- deeper sentiment analysis
- sophisticated content generation